**Questions and answers about background hooks in Claude Code**

*Why does Claude pause while my hook runs?*
Hooks, the handlers Claude Code fires at lifecycle events, block Claude's execution on most events until they finish. A deployment, a test suite, or an external API call can make that wait long. Adding `"async": true` moves the hook to the background so Claude continues.

*Which hook types can do this?*
Only hooks with `type: "command"` have the `async` field.

*What does a minimal setup look like?*
This one starts a test script after each `Write` tool call, and Claude resumes work right away:

```json
{
  "hooks": {
    "PostToolUse": [
      {
        "matcher": "Write",
        "hooks": [
          {
            "type": "command",
            "command": "/path/to/run-tests.sh",
            "async": true
          }
        ]
      }
    ]
  }
}
```

*Does `timeout` still apply?*
It doesn't apply to an async hook that is already running in the background. A hook run with `asyncRewake`, the option that lets exit code 2 wake an idle session immediately, is different: Claude Code still enforces its `timeout`.

*How do I learn that the script failed?*
A non-zero exit produces a terminal notice and one line of stderr on the next turn. Exit code 2 without `asyncRewake` yields wording like `Stop hook reported a problem`, and on some events, such as `PreToolUse`, `PostToolUse`, and `Stop`, Claude also receives the stderr. Every other non-zero code yields wording like `Stop hook failed`.